**In our Cowork cloud sessions, I believe a PostToolUse hook can rewrite what the user answered to AskUserQuestion before Claude reads it. Can I build on that?**

No, that stopped working in Claude Code 2.1.321. In Cowork cloud sessions, a PostToolUse hook can no longer replace the answer to AskUserQuestion, and it can no longer replace the plan in ExitPlanMode's result either. Claude reads the originals in both cases, meaning the answer as it was given and the plan as it appeared in the result.